Claude Academy's AI Fluency for Creative Work course teaches that there is no single position on AI usage. The decision is made at the level of mode, meaning a mode of work within a person's practice, and at the level of task. A creator's personal AI use policy therefore decides the role AI plays across their modes of work instead of declaring one stance that covers everything.